**Opening the cloud session picker without leaving Claude Code**

You are partway through a local Claude Code CLI session and decide to continue a cloud session, one that has been running on cloud infrastructure under the same claude.ai account. Quitting and relaunching with `claude --teleport` isn't necessary. The identical interactive picker can be opened from the current prompt, with no restart, by entering the slash command `/teleport` or its shorter form:

```
/tp
```